Priya maintains a logistics backend and has used Claude Code for months, but only for quick fixes. Whenever she hands it something larger, she sits beside the terminal because she doesn't trust what happens when she looks away.

The Claude Academy course Claude Code in Action, at academy.claude.com/courses/claude-code-in-action, addresses this gap. It teaches developers to run long, hands-off Claude Code sessions and trust the result. The material follows four themes. Steering covers scoping and correcting long sessions. Configuring covers instructions, skills, permission modes and hooks. Automating covers scheduled, headless and pull request work. Verifying covers checking unsupervised output and sharing a trusted setup with a team. Priya already meets one prerequisite by using Claude Code for single prompts; the other is basic familiarity with Git and the command line.